On weekends, Kofi tinkers with a program that turns his birdwatching voice-memo transcripts into tidy sighting logs using the Claude API. It runs only on his own laptop, and so far he has kept a secret in a text file and pasted it into each new terminal.

CLI sign-in is the authentication method meant for work on your own computer. Kofi installs `ant`, the command-line tool, and signs in through his browser:

```bash
ant auth login
```

The sign-in is scoped to one workspace in his Claude Console organization, and requests act as him. The CLI stores a short-lived access token on the laptop, so he has no key to create or copy.

One leftover can interfere. If `ANTHROPIC_API_KEY` is still set, the SDK and the CLI use it and don't look for the CLI sign-in, so Kofi unsets that variable.